The reference flow in the Zoom plugin's Android guide for the Zoom Meeting SDK has four stages:

```text
Android UI -> App Meeting Service -> Backend Signature API -> Zoom Meeting SDK
```

In the guide's diagram, each stage has an item listed beneath it. User actions appear under the Android UI, and a session state store under the App Meeting Service. Token/role policy is placed under the Backend Signature API, and meeting callbacks under the Zoom Meeting SDK. The plugin is partner-built for Claude.